A Claude prompt for turning design inspiration into a renovation plan should make three requests about the saved images: identify the style in them, explain what defines that style, and find materials that can actually be bought. The prompt should also ask for a spreadsheet organized by material category. That layout lets the user compare costs, compare quality, and see which choices are worth investing in.